`data`, in a default response from the Claude Rate Limits API workspace endpoint `/v1/organizations/workspaces/{workspace_id}/rate_limits`, contains only the rate limit groups that the workspace overrides. A rate limit group is one set of limits, such as those shared by several model versions or those for the Message Batches API. When a group has no entry, the workspace has no override for it and the organization-level limits for that group apply. Absence never signals unlimited use.